A ferry operator's booking assistant, built on Claude, stopped reaching the company's internal timetable server seconds after an administrator tidied up what looked like a stale certificate. Retrying changes nothing.

The link is an MCP tunnel in Claude Enterprise, and the item removed was a certificate authority (CA), which issues the certificate that the tunnel's proxy serves. Revocation has no grace period. Each install (one deployment of the tunnel stack) that still uses that CA has its requests fail immediately.

The failures end in one of two ways: an Owner adds the CA again, or the team replaces it. The state of the key decides which is allowed. If the CA's key could be exposed, never add that CA again, so replacement is the only route.